# Design note: tool handling for an inbox assistant on the Claude API

**Scope.** The assistant reads inbound email through a custom tool and builds reports through a second, slow custom tool. Both are client tools, so application code runs them when Claude returns `tool_use` blocks. The request also offers a server tool, which the API runs internally.

**Tool runner or handwritten loop.** The SDK's tool runner would run the tools and return their results automatically, and it is the default choice. This design wants custom control over execution, so the application writes the handling itself.

**Loop shape.** While `stop_reason` is `tool_use`, the application runs each named tool with its `input`. It then resends the earlier messages, followed by the response's unmodified `content` as an `assistant` message and a `user` message of `tool_result` blocks, errors included. The `tools` sent match those of the first request.

**The slow report tool.** A `tool_result` block accepts an optional `status` field, used for async tool calls. It allows the application to answer the call while the report is still being built and to deliver the output in a later `tool_result` block. Async calls have additional requirements for the request and the loop, which the implementation must also meet.

**Email bodies.** Senders control what an email says, and a message could embed instructions aimed at redirecting Claude (indirect prompt injection). Email text is therefore untrusted. It stays in `tool_result` blocks and is never copied to the `system` prompt or to ordinary user `text` blocks.

**Mixed turns.** A turn may call a client tool and also a server tool whose result block has not arrived. The reply then contains `tool_result` blocks exclusively. Added text would end the turn early, and for a directly called server tool the request would fail with a 400 error naming it.